Half the laptops at Marisol's logistics company skipped the last few app updates. She plans to switch Claude Desktop from the company's cloud provider to Claude Enterprise on Monday and catch up the stragglers later in the week.

The order needs to be reversed. Each user's work migrates on whichever version is installed when that person first opens Claude Enterprise after the configuration change, so every computer should reach Claude Desktop 4.16336.0 or later beforehand. A higher minimum applies if Anthropic has turned on the migration of memory, which copies Claude's memory notes and project memory, for her organization. Her Anthropic account team can say whether it is on. In that case every computer needs 6.6395.0 or later. Older releases can move a migrated project to the user's Claude account before Claude copies its memory, and that project's memory is then not copied.